**How to set up the MakeBox for Etsy plugin in Codex**

This procedure is for an Etsy seller who wants help with keyword research, listing creation, Etsy SEO (search engine optimization) or shop management, the four functions that MakeBox for Etsy offers. The plugin appears in the Claude plugin marketplace on claude.com.

1. Install MakeBox for Etsy. The sign-in comes after installation.
2. In Codex, open Settings.
3. Go to Plugins.
4. Select MCPs.
5. Choose the entry named makebox.
6. Select Authenticate and sign in to MakeBox.

The sign-in to MakeBox is needed one time. Steps 2 through 6 describe the menu path for Codex specifically.

None of these steps attaches an Etsy shop. The account being signed in to at step 6 is MakeBox, and the seller's Etsy shop gets connected within MakeBox itself. The plugin is never the channel for that connection, so a seller should look in MakeBox, not in the plugin's settings, when it is time to link the shop.

Consider a seller who has installed the plugin, followed Settings, Plugins, MCPs, makebox, Authenticate, and now wonders where to add the Etsy shop. The one-time MakeBox sign-in is finished at that point, and the shop connection belongs in MakeBox.